**Q: We have roughly 600 support transcripts to categorize, and one agent conversation clearly can't hold them all. Does Claude Managed Agents have anything for jobs this size?**

Yes, dynamic workflows, a beta feature of Claude Managed Agents. You describe the work, and the agent writes a program for it, called a workflow. That program runs other agents, gathers what each one returns, and combines the results. Because the work is spread across many agents, the session's agent can take on a task that is too large for a single conversation, such as a review of hundreds of documents. One execution of the program is a workflow run, and the server carries it out in the background. The agent can do this only when the `workflows` setting in its `multiagent` block has dynamic workflows turned on.